The Admin API's exception for API keys has two intended cases, and a tool that can't send an access token is one of them; the other is an automated job that manages admins. An admin grants the exception on the Claude Console's Security page by turning on **Allow API keys to perform sensitive actions**. Doing so means accepting that a leaked key could also perform sensitive actions, which are requests that change access, weaken protections, or move data. The admin turns the setting off again once nothing needs it.